**Allowing a network folder instead of picking it**

Choosing a folder in a picker used to be the required step whenever someone wanted Claude to work with a folder on a mapped network drive. On Windows, for tasks on the user's computer, that step was replaced by a request for permission: the user names the folder, Claude asks to be allowed to use it, and the question comes once per task. The change shipped on 2026-12-18 in Claude Desktop v19.39161.4.